Two features run on Claude Platform OAuth. Signing in with Claude lets a product's users sign up and log in with their Claude account. Linked billing lets a product's customers pay for the Claude usage in that product through their own Claude organization. In each case, people approve what the product asks for using their Claude account. The service is a prerelease Beta Service: its endpoints, parameters, and behavior can change during the beta, and it might not be suitable for production use.